**Where a commerce agent's tools begin and end**

A commerce agent simplifies buying and selling across an online catalog, and it acts through tools. Anthropic's "A guide to the anatomy of effective commerce agents", by Ali Shazal and Matthew Koen (September 2, 2026), draws a firm line around what those tools should contain.

A commerce company already runs search and ranking, a cart, a preferences and profile store, inventory, promotion and campaign engines, and sales analytics. Each encodes logic tuned over years and sees signals the model never will, so the guide advises calling these systems and not reimplementing them. Their logic ends at the tool boundary, and the model's judgment starts there. Results from `search_products` should arrive ranked; the agent chooses which ones serve the user's goal, how many to show and how to present them.

The boundary can also fill up with logic the backend lacks. The authors describe an availability check that calls the catalog for the SKU, the inventory service per store and the fulfillment service for cutoffs, then applies substitution rules and pickup eligibility in its own code. Such a tool is overloaded with domain knowledge and hard to keep correct as rules change. The fix is a single backend endpoint that answers the question, called by an agent tool. Some fan-out is genuine, however: a merchant's "get today's snapshot" query reads sales, inventory and campaign status in three independent calls.

Whatever a tool returns becomes context. It should keep the fields the model reasons with and drop the others, with image URLs on every search row the usual offender. The tool can reshape the raw response and append a next step when the data doesn't make it obvious. Errors benefit most: "Include a product ID when querying availability" helps the model more than a generic 403.